**Attributes of an `items` entry in `anthropic_skills`**

`items` is the list returned by the `anthropic_skills` data source in the Anthropic Terraform provider (`anthropics/anthropic`, public beta). Each entry describes one skill through six read-only attributes: `created_at`, `display_name`, `id`, `latest_version_id`, `source` and `updated_at`. The two time fields are strings: `created_at` holds an ISO 8601 timestamp of when the skill was created, and `updated_at` holds an ISO 8601 timestamp of when it was last updated.

```hcl
data "anthropic_skills" "all" {}

output "created" {
  value = data.anthropic_skills.all.items[*].created_at
}
```